**Worked example: which events in a multi-model conversation break preserved thinking?**

Preserved thinking on the Claude API lets a harness replay `thinking` blocks, subject to a prefix check that the history before each block is unchanged. The three cases below test what counts as a change.

**Case 1: moving up with the history intact.** A conversation starts on Claude Haiku 5.5 and is then sent, thinking blocks included, to Claude Opus 5.5. Claude Opus 5.5 reads those blocks and prefix-checks them. Nothing was edited, so the findings are `[]`. A Claude Sonnet 5.5 block gave the same result when observed on 2026-10-14.

**Case 2: moving up after a rewrite.** The setup is the same, but the harness first edits the opening user message. Claude Opus 5.5 was observed to drop the block with `prefix_binding_mismatch`. Being able to read another model's block brings the prefix check along with it, and the switch does not erase the earlier edit.

**Case 3: an outside model takes a turn.** A conversation on Claude Fable 5.1 hands one turn to a model that is not Claude. The harness appends the reply as a regular assistant message:

```json
{
  "role": "assistant",
  "content": [{"type": "text", "text": "The build passed."}]
}
```

The message may contain `text` and `tool_use` content and carries no `thinking` block. Provided no earlier content changes, the prior thinking remains valid. When Claude Fable 5.1 resumes, the thinking it produces after this turn holds up as well.